How many internal plugins does the company have right now? The head of IT at a ferry operator needs that count for an afternoon meeting, but the company's own encryption key has been unreachable since morning. Her developer assumes that the inventory script is useless until it returns.

He can run it. A Claude Enterprise organization whose customer-managed encryption key is unavailable can normally still read and list plugins through the Plugins API:

```
GET /v1/organizations/plugins
GET /v1/organizations/plugins/{plugin_id}/versions
```

Only the five encrypted fields are returned as `null`: `display_name`, `description`, `manifest_version`, `release_notes`, and `components`. The remaining fields keep their usual values, so counting plugins and versions works. The script has to tolerate `null` in those five fields and should not report them as left empty by the authors. Success is normal but not certain, because these requests can also return `503` during the outage.